# Designing hand-written code on top of generated code

Most of the anthropics/anthropic-sdk-typescript repository is generated from an OpenAPI spec, with hand-written code on top. The design rules in its contributor guide, `CLAUDE.md`, start from reuse. A new sibling takes the shape of the existing ones, and a shared helper is extended rather than copied into a feature's folder. A helper with a single caller is inlined. Whoever extracts a helper moves every existing caller onto it within the same PR. Caches face a higher bar: one is added only for a cost that has been measured, and the PR gives the number.

Reuse extends to types. Generated types are preferred to hand-written copies, and type safety comes first. The guide allows that bypassing the type system is occasionally necessary, yet treats it as a usual sign that restructuring is due. Checker suppressions should be rare, because they usually point to code doing something wrong. The code or its types get fixed first, and a surviving suppression names its rule and has an obvious reason.

The guide also favors code that passes through whatever it doesn't handle, because such code needs no complete list of generated fields, variants or names. Where a hand-written list does exist and a missed member would cause a bug, such as a new field dropped quietly, the list needs a *tripwire test*.

A tripwire test asserts no behavior. It compares the hand-written list with the generated type the list was derived from, and it fails when the spec changes one without the other. Its failure message or comment names the hand-written code to update. If the compiler or type checker already checks the list against the generated type, no test is needed. Tripwires are a stopgap: each one goes away once the generator emits the code that depends on generated output.